At a ticketing company, agents move from one customer engagement to another, yet the side panel keeps displaying the first customer's notes. The team lead who maintains this Zoom Contact Center web app needs the panel to follow the switch.

The Zoom plugin, a partner-built Claude plugin in anthropics/knowledge-work-plugins, does this in its Contact Center web example with a listener for the `onEngagementContextChange` event:

```javascript
zoomSdk.addEventListener("onEngagementContextChange", (evt) => {
  currentEngagementId = evt?.engagementContext?.engagementId || "";
  if (currentEngagementId) ensureState(currentEngagementId);
  render(currentEngagementId);
});
```

Three steps run on each event. `currentEngagementId`, the variable tracking the active engagement, takes the ID carried by the event. When that ID is not empty, `ensureState` creates a default notes-and-draft entry for it unless one already exists. Finally, `render` is called for that engagement, so the display matches what the agent is now handling. The event name also appears among the capabilities passed to `zoomSdk.config`.